The Otto Travel plugin for Claude lists tools, the named operations it offers, for three kinds of business travel booking:

- Flights: `search_flights`, `query_flights`, `book_flight`
- Hotels: `search_hotels`, `get_hotel_rooms`, `book_hotel`
- Rental cars: `search_cars`, `book_car`

Flights and hotels each have three tools, and rental cars have two. These names appear on the plugin's page in the Claude marketplace.